**Which suffixes do Zoom Phone Common Areas scopes carry?**

Two variants exist for each of the 17 Zoom Phone Common Areas endpoints, one with the suffix `:admin` and the other with `:master`. "Delete a common area" shows the pattern with `phone:delete:common_area:admin` and `phone:delete:common_area:master`. No Common Areas endpoint is given a scope without a suffix. This pairing comes from the granular OAuth scopes reference at `skills/oauth/references/granular-scopes.md`, part of the partner-built Zoom plugin kept in the GitHub repository anthropics/knowledge-work-plugins.